Half of the teachers in Angela's upcoming AI workshop bring laptops to every meeting, and the other half prefer pen and paper. As assistant principal, she wanted both groups to complete the same activities and wondered whether she had to build two versions herself.

The learner workbook from the AI Fluency for pK-12 Train the Trainer course on Claude Academy already comes in two downloads suited to these two habits. The HTML file is a fillable copy, which a trainer can email or post. The PDF is a printable version. Angela emails the HTML file to the laptop users, or posts it where staff can pick it up, and prints the PDF for colleagues who want to write by hand. Both downloads come from the buttons at the bottom of the workbook.